**Q: I'm new to the Zoom plugin for Claude. Does it have a list of Contact Center endpoints for things like flows, inboxes and opening hours, and how many are there?**

Yes. The Zoom plugin lives at `partner-built/zoom-plugin` in Anthropic's knowledge-work-plugins GitHub repository, and its Zoom Contact Center API reference is `skills/rest-api/references/contact-center.md`. That file groups endpoints by tag, meaning a named category of operations. Six of its tags cover what you describe and the areas next to it:

| Tag | Operations |
|---|---|
| Flows | 11 |
| Inboxes | 18 |
| Logs | 5 |
| Messaging | 1 |
| Notes | 4 |
| Operating Hours | 14 |

Every path in the reference sits under the base URL `https://api.zoom.us/v2`, so `/contact_center/flows` is called as `https://api.zoom.us/v2/contact_center/flows`.